Tomás is writing a test plan for a seating-chart tool that wedding planners use in Claude. He needs a list of every place where the tool's interface can appear, and a name for the thing that he is testing, since the tool can render more than once.

For an MCP App, that thing is a view: one rendered instance of the app's UI in Claude. On the web and in Claude Desktop, Claude shows a view in three places:

* **The conversation**, where the view appears inline
* **The side panel**, a panel next to the conversation, which stays visible
* **Full screen**, where the view fills the chat area

His plan should cover all three. It should also note that the side panel isn't available in every organization or conversation, so some planners may not see that placement.